Task 1 of the initiating-coverage skill, named Company Research, opens a five-task workflow for equity research initiation reports in Anthropic's financial-services GitHub repository. Its purpose is to research a company's business, management, competitive position, industry and risks. The task is fully independent and needs only a company name or ticker symbol. Once that input is verified, the skill tells Claude to load detailed instructions from `references/task1-company-research.md`, carry out the qualitative research workflow and deliver the research document.